"Team and Enterprise plans" is a collection of articles in the Claude Help Center, found at support.claude.com. Its subject is running Claude for a whole organization on a Team plan or an Enterprise plan. The articles explain how to set up a workspace, how to add seats, and how to administer Claude across the organization. The collection's address is https://support.claude.com/en/collections/9387370-team-and-enterprise-plans.